`event_deltas[]` is repeated once for every event type that a Claude Managed Agents stream should preview during generation. A request for both supported types looks like this:

```
GET /v1/sessions/{id}/events/stream?event_deltas[]=agent.message&event_deltas[]=agent.thinking
```

Either value may also be sent alone. The parameter affects only the connection whose request carried it, not the session as a whole. The server answers with a 400 if any value is something other than `agent.message` or `agent.thinking`, and likewise if the request holds more than 100 values.